**`MAX_MCP_OUTPUT_TOKENS` in Claude Code**

`MAX_MCP_OUTPUT_TOKENS` configures the maximum size of a result that an MCP server's tool returns in Claude Code. The limit that it changes is 25,000 tokens. It belongs to Claude Code: in claude.ai and Claude Desktop, the tool result limit is about 150,000 characters instead. A developer building an MCP server for Claude plans tool output around the 25,000-token figure for Claude Code users, knowing that the value is adjustable.